**Timeouts, network faults and version mismatches: codes 4, 5 and 7**

When a Zoom Windows SDK authentication request times out, the `AuthResult` code is 4, and the Zoom plugin in Anthropic's knowledge-work-plugins repository recommends checking the network; the enum is `AUTHRET_OVERTIME`. A network problem yields 5, which calls for looking at firewall and internet access, under the enum `AUTHRET_NETWORKISSUE`. A mismatch in SDK version yields 7 and is fixed by updating the SDK, and its enum is `AUTHRET_CLIENT_INCOMPATIBLE`.